A logistics company's nightly job collects cloud sessions for all of its warehouse projects in one request. It ran well for months, then began failing as usage grew.

The job calls `GET /v1/compliance/apps/sessions/remote`, the Claude Compliance API list of sessions that run in the cloud. When the projects named in `project_ids[]` together hold more than 5,000 sessions, the endpoint returns a 400 `invalid_request_error`:

```text
The projects in project_ids[] have too many sessions to list by project. Send fewer projects, or list without project_ids[]: each session names its project in claude_project_id.
```

Two fixes exist. The job can send fewer projects per request, or it can drop the filter and match on each session's `claude_project_id`, accepting that the unfiltered list omits some sessions. If the request names only one project, the second sentence of the message starts with `List without project_ids[]`.